**How controls work in Claude for Small Business**

Claude for Small Business is Anthropic's set of connectors and ready-to-run workflows that put Claude inside the tools business owners already use. With its fall release, which brought the product to 43 workflows and added 27 new integrations, Anthropic reported a finding from the spring Claude SMB Tour: half of the owners it surveyed named data security as their biggest hesitation about using AI. Anthropic described four controls alongside that finding.

The first is approval mode, the default starting state of every workflow. In this mode Claude drafts the work, stages it, and waits for the owner's OK. An owner who has become comfortable with a workflow can let it run on its own. That decision is made one workflow at a time, and the owner can switch a workflow back to approval mode whenever they want.

A second control is built into certain workflows, which stop short of the last step. Payroll is Anthropic's example: Claude stages the run in Gusto, and the owner is the one who submits it.

Third, the permissions a business has already set in its software continue to hold. An employee who cannot see something in Intuit QuickBooks or Google Drive cannot see it by going through Claude either.

The fourth concerns model training. Anthropic states that, by default, it does not train on a business's data on Team and Enterprise plans. The statement names those two plans and describes a default. Anthropic directs readers to its Trust Center for full details on these controls.